Latency figures for a greenhouse-irrigation assistant look suspiciously short. The developer takes the first turn entry in each trace as the time spent on a grower's request, yet growers report longer waits whenever the agent paused for the application to act.

The assistant runs on Claude Managed Agents (beta, header `managed-agents-2026-04-01`) with async tools, and its traces consist of OpenTelemetry spans, which are timed units of work. A turn span covers one period of the `running` status, which isn't always a whole turn. When a turn goes idle at `requires_action`, that turn has more than one turn span.

Reading only the first span therefore misses the later periods of `running`. The developer should collect every turn span that belongs to the turn and should not assume one span per turn.